**Q: I went looking for `memoryVersions.delete` in the Anthropic TypeScript SDK. What can I actually do to a memory version?**

There is no `delete` on that resource. The beta resource `client.beta.memoryStores.memoryVersions`, which covers the memory versions in a memory store, has three methods: `retrieve`, `list` and `redact`. It has no create or update method either.

`redact` is the only one of the three that sends a POST. It takes the version's ID first and a params object second, calls POST /v1/memory_stores/{memory_store_id}/memory_versions/{memory_version_id}/redact, and returns a `BetaManagedAgentsMemoryVersion`, the same type that `retrieve` returns.

```ts
client.beta.memoryStores.memoryVersions.redact(memoryVersionID, { ...params });
```